AWS IAM governs who belongs to a Claude Platform on AWS organization; membership is not managed in the Claude Console. IAM also federates sign-in to the Claude Console, meaning users enter through their AWS identity. To do so, a user must first assume an IAM role that carries this permission:

```
aws-external-anthropic:AssumeConsole
```